When someone adds a connector in Claude and sees a dialog box with a **Continue with Claude** option, the connector's developer has asked Anthropic to switch that dialog box on, and Anthropic has reviewed the connector beforehand. Without such a request, the listing's users never get the offer. The feature behind this behavior is called sign-up from your connector, and it belongs to signing in with Claude, which is in beta.